**I assumed that writing to the prompt cache on Claude Opus 4.5 costs the normal input rate. Is that wrong?**

Yes, cache writes cost more than regular input. The base input price for Claude Opus 4.5 is $5 per million tokens. A 5-minute cache write is $6.25 per million tokens, and a 1-hour cache write is $10, double the base rate.

The saving comes on reads. A cache read on Claude Opus 4.5 costs $0.50 per million tokens, or 10% of base input. As an example, writing one million tokens to the 5-minute cache and later reading one million cached tokens totals $6.75. That 10% ratio is specific to certain models, Claude Opus 4.5 among them; some other Claude models charge 5% or 2.5%.